The Granola plugin for Claude goes beyond reading meetings, since its Claude Marketplace listing also shows tools for creating and editing notes in Granola, the AI notepad for meetings. They include:

```
create_meeting_note_from_transcript
generate_summary
list_templates
update_private_notes
update_meeting_title
update_summary
```

Three of these six names start with `update_`, and they refer to private notes, the meeting title and the summary.